**Q: I'm the owner of our Claude Team workspace and the scientists are asking for Benchling. Where do I turn it on?**

Organization Owners on Claude Team and Enterprise plans add the Benchling connector from the admin area:

1. Go to Admin settings > Connectors.
2. Click "Browse connectors".
3. Click "Benchling".
4. Click "Add to your team".
5. Follow the link provided to get a Server URL from Benchling.
6. Paste that Server URL into the field provided.
7. Click "Continue".

Your Benchling tenant must also have Benchling AI (Deep Research) and Benchling remote MCP (Model Context Protocol) enabled, plus access to the V3 APIs, including the AI Agents endpoint.